**Q: After updating Claude Code, `claude daemon status` shows a warning with two different version numbers. Did my update only half install?**

The warning means the running supervisor is on a different version than the `claude` you just invoked. The supervisor is the background service that hosts Claude Code's background sessions for agent view (research preview), and the mismatch happens after an update that it hasn't restarted into yet. `claude daemon status` shows both versions so you can compare them.

The warning also tells you how to pick up the new version:

```bash
claude daemon stop --any
```

After an auto-update, the supervisor restarts itself onto the new version and moves idle sessions over in the background, so the warning reflects a restart that hasn't happened yet.